**64 KiB, uncompressed**

No more than 64 KiB of an AI security server's reply is read by Anthropic, and that reply can't be compressed. This matters to a server that adds its own fields to the JSON, which is permitted because unknown fields are simply ignored. The reply must also come straight from the configured endpoint, as Anthropic won't follow a redirect, and any cookies it sets are disregarded. These rules govern the verdict response in Inference hooks, the Claude Enterprise-only feature where an organization's HTTPS service allows or denies requests.